A shared issuer, meaning one that other organizations also use, such as Google or GitHub Actions, needs limits when you upgrade self-hosted Claude Managed Agents from 0.17.0 or earlier. Restrict who gets a role, or the server might not start, or strangers might be able to sign in. Any service that verifies agent tokens also needs its rules updated for the new claims. Without that update, a deny rule on `sub` lets tokens through.